**There's a backup slide I don't want shown in the meeting, but I'd hate to lose it. Any option besides deleting?**

Use Skip slide. In Claude Slides, Skip slide leaves that slide out when you present the deck and when you download it, but the slide is not deleted and stays in the deck. Keep in mind that it affects downloads as well as presenting, so a skipped slide won't be in a file you send someone. For other structural work, the slide thumbnails are where you add new slides, change their order or duplicate one.